**Lines of code accepted** is a metric on the Claude Code dashboard in the Claude Console, used by API customers. It totals the lines that Claude Code's Edit and Write tools added or removed in edits that were accepted. Rejected suggestions are left out of the count. The total also doesn't go down when those lines are deleted at a later time.